**Need a copy-paste for Helm: verify and serve the cert after setup added a CA to a Claude Enterprise MCP tunnel.**

With OpenSSL 3, pull `ca.crt` and `tls.crt` out of the `mcp-tunnel` Secret, verify the pair, then restart the deployment:

```bash
kubectl -n mcp-tunnel get secret mcp-tunnel -o jsonpath='{.data.ca\.crt}' | base64 -d > ca.crt
kubectl -n mcp-tunnel get secret mcp-tunnel -o jsonpath='{.data.tls\.crt}' | base64 -d |
  openssl verify -no-CApath -no-CAstore -CAfile ca.crt &&
  kubectl -n mcp-tunnel rollout restart deployment/mcp-tunnel &&
  kubectl -n mcp-tunnel rollout status deployment/mcp-tunnel
```

Two cautions apply. Line one overwrites any `ca.crt` already in your current directory. And unless the check prints `OK`, meaning the stored certificate authority (CA) signed the server certificate, don't continue and don't revoke anything. Substitute your install name if it isn't `mcp-tunnel`. Research preview tunnels need release 3.0.0 or later.